Prompt hooks and agent hooks in Claude Code are handlers that use an LLM prompt or a subagent, and they run automatically at points in the session lifecycle. On top of the common fields that hook handlers share, they accept two fields of their own. The `prompt` field is required and holds the text sent to the model. The `model` field is optional and selects the model that performs the evaluation. When `model` is left out, the hook falls back to the model Claude Code uses for background functionality.